**Am I right that Doppel can turn around a detection fix in hours now that it uses Claude?**

Yes, that matches what Anthropic's Doppel case study reports. After a miss, meaning an email that Doppel's phishing detection judged wrongly, Doppel creates and tests a fix with Claude within hours. The same work previously took days, weeks or months. The "within hours" figure covers creating and testing the fix; according to the case study, fixes then reach production in daily releases. A person still gives final sign-off on detection changes that hold up against Doppel's evaluations.